A company that localizes machinery manuals wants each translated manual back in a single response, and some run to around 200,000 tokens. The developer currently generates chapters separately and stitches them together.

The Message Batches API offers a beta for longer responses. With the beta header `output-300k-2026-03-24`, a batch request can produce up to 300k output tokens. The supported models are Claude Opus 5.5, Claude Opus 5, Claude Sonnet 5.5, Claude Sonnet 5, Claude Haiku 5.5, Claude Opus 4.8, Claude Opus 4.7, Claude Opus 4.6, and Claude Sonnet 4.6.

Claude Opus 5.6 does not appear in that list; its stated max output is 128K tokens, the synchronous Messages API limit. To get a whole manual at once, the developer should pick a listed model such as Claude Opus 5.5, submit through the Message Batches API, and send the beta header.